**We govern the rest of our stack in Snyk, but I thought it had nothing to do with Claude. Would we need another tool to list our approved MCP servers?**

Snyk can provide that list. Its integration with the Claude Compliance API gives security and compliance teams a complete inventory of their Claude Enterprise environment, including models, approved MCP servers, and tool-level permissions. The inventory appears in the platform you already use to govern the rest of the stack.

To connect, ask your Claude Enterprise organization's Primary Owner to enable the Compliance API, since nobody else can. Then create an access key and follow the Snyk setup guide.